**Refreshing a token count on an old user turn**

A harness shows the model a running token count or status line by attaching it to the latest user turn, then cleans it off or updates it next time. Diffing two consecutive Claude API requests exposes a stripped reminder as a removal from an earlier message:

```text
messages[2] (user) content[1] (text) removed: {"text":"<reminder>Answer in one sentenc...
```

With Claude Mythos 5.2 and other models that have preserved thinking, replayed reasoning must match the messages that came before it, and this message has changed. The pattern is called injection.